**Q: Am I right that Claude can't delete Salesforce records through the Headless 360 server in Anthropic's small-business plugin?**

Yes: the plugin's connector notes state that there is no delete. Headless 360 is owner-added, as a custom connector with a per-org address, and it uses four tools in one flow every time:

1. `discover` takes a goal in plain words and returns ranked operations.
2. `describe` shows the parameters of the chosen operation.
3. `dispatch_readonly` runs any read, such as a count, a SOQL query or a search.
4. `dispatch` runs only a write the owner approved, and it enforces the signed-in user's access.

The plugin tells Claude never to `dispatch` a read and never to `dispatch` an operation it did not `describe`.